Why did the detective accuse the butler on page two? The developer of a mystery-story generator wants to see how Claude reasoned its way there, so she starts writing a decoder for the encrypted files accumulating in her company's bucket.

The decoder is a dead end. Her Claude Platform workspace uses Enterprise Frontier Safeguards (EFS, in beta), and those files are Sealed Safety Data: prompts, responses, and model reasoning, encrypted in Anthropic's format. Her team can't read Sealed Safety Data, even though the bucket belongs to them.

The form meant for people at her company is the Transcript, a readable copy of a prompt and response. Anthropic sends Transcripts to the bucket selected under **Safety Case and Transcript storage**, which should be the same bucket chosen under **Sealed Safety Data storage**. She should leave the bucket's existing contents as they are.